After an Activity Feed request on Claude Platform on AWS fails because the Compliance API is off, the fix has three steps: turn the API on in the Claude Console, wait about 1 minute, and repeat the request. For the first step, open the Compliance page (platform.claude.com/data-controls/compliance) and use the control labeled **Compliance API**, which is a toggle.